The rerouting rate shows how often support tickets must be reassigned after their initial routing, and the escalation rate shows how often they must move up to a higher support tier. Both help evaluate a Claude ticket router, and both can be useful without an LLM too. A low rerouting rate suggests that the first routing decision was accurate, while a low escalation rate often indicates the same thing. Aim for rerouting below 10 percent, where top-performing systems get to 5 percent or less. For escalation, strive for under 20 percent; best-in-class systems reach 10 percent or less.